**`APIConnectionException` after timeouts (Claude API PHP SDK)**

`Anthropic\Core\Exceptions\APIConnectionException` is what a call in the Claude API PHP SDK throws once its attempts have timed out. It does not appear at the first timeout, since the SDK retries a timed-out attempt. Wall-clock time can therefore reach the timeout multiplied by (`maxRetries` + 1), plus backoff, the pause between attempts. With a 5-second timeout on the HTTP client and `maxRetries` at its default of 2, the wait can reach 15 seconds plus backoff before the exception arrives.